**Q: When the Zoom API keeps failing, how does the Zoom plugin's reference architecture stop hammering it, and for how long?**

It uses a circuit breaker, an object that refuses calls for a while after repeated failures. The Zoom plugin's distributed meeting fallback reference (anthropics/knowledge-work-plugins) defaults to a `threshold` of 5 failures and a `coolDownMs` of 15,000 ms:

```ts
export class CircuitBreaker {
  private failures = 0;
  private openUntil = 0;

  constructor(private threshold = 5, private coolDownMs = 15_000) {}

  canCall() {
    return Date.now() > this.openUntil;
  }

  recordSuccess() {
    this.failures = 0;
  }

  recordFailure() {
    this.failures += 1;
    if (this.failures >= this.threshold) {
      this.openUntil = Date.now() + this.coolDownMs;
    }
  }
}
```

Each `recordFailure()` raises the count, and once the count reaches the threshold, `openUntil` moves to now plus the cool-down. `canCall()` returns true only after that moment has passed. A call to `recordSuccess()` sets the failure count back to 0.